Claude can read and edit the content of a Mintlify documentation project directly, working on the user's own project. The channel for this is Mintlify's MCP server. The plugin that provides this direct project access is the Mintlify plugin, found in the plugin marketplace on claude.com.